**The Claude directory developer portal**

The developer portal at claude.ai/directory/manage is where a developer tracks what they have submitted to the Claude directory. It accepts two kinds of submission, plugin bundles and MCP connectors, and shows one status for each. That status answers a practical question: whether Anthropic is working on the submission, whether it is waiting on the developer, or whether it is live. Review time isn't fixed.